**Before shifting production traffic between Claude Fable versions**

Two Claude Fable models draw on one shared rate limit: Claude Fable 5 and Claude Fable 5.1. A team used to that arrangement might assume the next version joins it, but it doesn't. Requests that name `claude-fable-5-2`, the ID for Claude Fable 5.2, fall under a distinct rate limit. For that reason, looking up your rate limits is a step to complete ahead of the production switch to Claude Fable 5.2.